**Decision Guide: Does the Pendo Connector for Claude Fit the Task?**

A team that is weighing the Pendo connector, which connects Claude to Pendo's product analytics and behavioral data, can check its needs against what the Claude marketplace listing states.

**Is the task close to one that the listing names?** The listing says that the connector supports real-time product data integration for tasks like churn investigation, adoption analysis, support ticket enrichment, and customer call preparation. A request to prepare for a call with a customer matches one of these directly, and so does a request to enrich a support ticket. Because the four are offered as examples, a different task may still fit if it relies on the capabilities in the next question.

**Does the work depend on data that the connector reaches?** Three capabilities are described: analyzing pages, features, and events; querying user behavior; and accessing metadata about accounts and visitors. Work built on any of these falls within the described scope.

**Do the available tools cover the subject?** The connector's tools, the named operations that it provides, number eleven:

- `accountMetadataSchema`
- `accountQuery`
- `activityQuery`
- `guideMetrics`
- `list_all_applications`
- `pes`
- `searchEntities`
- `segmentList`
- `sessionReplayList`
- `visitorMetadataSchema`
- `visitorQuery`

When the answers to these three questions are yes, the Pendo connector's described scope matches the task.